`GheWebhookSignatureInvalid` is the Compliance API object behind the activity type `ghe_webhook_signature_invalid`. It records that webhook signature validation failed. Each such activity returned by `GET /v1/compliance/activities` includes an `actor` and a `ghe_configuration_id` string, which is the ID of a GitHub Enterprise (GHE) configuration. Both of these fields are non-optional on this object.